**Allowed methods versus editability in a Claude Tag domain entry**

Which methods an entry allows and whether the API can alter that entry are separate matters in Claude Tag, although both use similar wording. Allowed methods are what claude.ai describes with its **Read-only** label. Whether an update or delete is possible through the Claude Tag API (in beta, Claude Enterprise organizations only) depends on a Boolean in the entry's response, which has no link to the label or to Claude Tag read-only mode. That Boolean is `read_only`.